Successful responses from the Claude API don't prove that an end customer (a vendor's own customer) still qualifies for zero data retention (ZDR): misrouting a request to the wrong workspace raises no error, and Anthropic can take an approval back. Detecting a withdrawal requires a recurring check of every user profile. The value to watch is the data retention exemption status, and once it stops being `active`, the vendor returns that traffic to 30-day retention by switching workspaces.